"But it has the star" is the first reaction when a comic-lettering app's setup script is denied while creating a second workspace. The script runs under a role on Claude Platform on AWS whose IAM statement reads:

```json
{
  "Effect": "Allow",
  "Action": "aws-external-anthropic:*",
  "Resource": "arn:aws:aws-external-anthropic:us-west-2:123456789012:workspace/wrkspc_01AbCdEf23GhIj"
}
```

The wildcard does include account-scoped actions, but the workspace ARN in `Resource` silently filters them out, so the role never receives them. `CreateWorkspace` and `ListWorkspaces` are lost this way. So are the encryption key actions and the account-scoped telemetry destination actions. To create and list workspaces, the setup script can run under a separate provisioning role that allows `aws-external-anthropic:CreateWorkspace` and `aws-external-anthropic:ListWorkspaces` with `Resource: "*"`.